**Q: Does Anthropic's Claude Code modernization webinar get into lessons from actual enterprise programs, or only the tooling?**

It covers both. Beyond the tooling, Anthropic's on-demand webinar "Modernizing Legacy Code with Claude Code" addresses why modernization programs fail and what changes when agents do the work. It also shares lessons from real-world enterprise modernization programs, including programs in regulated industries. On the tooling side, the webinar explains the code modernization plugin and includes live demos of Claude Code on real codebases. One of its three featured speakers is Belinda Neal, Anthropic's Managing Director for Financial Services, who appears alongside Harsh Patel of Applied AI and Morgan Lunt of Claude Code.